`inference_geo` is the Messages API parameter for data residency on Claude Platform, and it determines where model inference runs. A developer can apply it in two ways. One is to add it to each `POST /v1/messages` call with the value `"us"` or `"global"`. The other is to configure a default for the whole workspace through the `default_inference_geo` setting in the Claude Console. The parameter works on select models only.